**Tracing where a saved preference came from**

If a customer's preferences file lists the wrong jacket size, a developer will want to know which session wrote it. Claude Managed Agents makes that question answerable for memory stores, its public beta feature for files that last across sessions. No write goes unrecorded: each is kept as an unchangeable entry tied to the session responsible. These entries are the store's memory versions, and reviewing them is how the store's history is audited.